**Q: My system prompt is about 1,500 tokens. I never bothered with caching on Haiku because you need at least 4,096 tokens. Still true for Claude Haiku 5.5?**

No, that threshold is out of date for this model. The 4,096-token minimum applied to Claude Haiku 4.5. On Claude Haiku 5.5, the shortest prompt that can be cached is 512 tokens. A 1,500-token prompt sits between those two numbers, so it is cached on Claude Haiku 5.5 provided the request sets `cache_control`, the field that marks a prompt for caching. If your code already sends `cache_control` on prompts in that range, nothing needs to change. Since you skipped it, add it now.